**How to Connect Claude to Ivo and Fill In Missing Field Values**

These steps use the Ivo plugin from the Claude marketplace, which links Claude to contracts in an Ivo workspace.

1. **Check the account.** The plugin requires a paid Ivo account, and that account must have Intelligence access.

2. **Check room permissions.** You also need permission to the contract rooms that are relevant to your work. Creating and filling fields applies to rooms that are accessible to you.

3. **Connect.** Use your workspace's MCP URL and OAuth to make the connection between Claude and Ivo.

4. **Define a field if you need one.** Ivo Assistant is the part of Ivo that replies to the plugin's queries, and the plugin can create AI-field definitions through it. A definition that already exists is not edited or deleted.

5. **Extract the missing values.** Ask Claude to extract field values that are missing in an accessible room. Ivo Assistant handles this step as well. Where an answer already exists, it is skipped, and the contracts themselves are not edited or deleted.

6. **Find the record.** Every query, together with the reply from Ivo Assistant, is saved in your Ivo workspace as a chat thread. The thread is identified by chatId.